**Plain-language search over an Ironclad repository and workflows**

To find something in an Ironclad contract repository or in Ironclad workflows, a user can put the question to Claude in everyday words and have Claude run the search. Ironclad claims that the correct contracts and answers come back instantly. The piece that gives Claude this access is Ironclad's MCP (Model Context Protocol) server, which is offered in the Claude marketplace under the name Ironclad Contracts.